A SOX control sample has to grow when the control carries higher risk, and it also has to grow when prior-year results showed deficiencies in that control. It may need to grow when external auditors rely on the control. Risk level, prior year results and reliance are the three sample size adjustments named in the sox-testing skill, which ships with the Finance & Accounting plugin in Anthropic's anthropics/knowledge-work-plugins repository.